Four starting points are open to a developer deciding how a Claude Code check should begin. It can be invoked deliberately, fire inside the skill that produces the work, be called at the end of another skill, or be attached to a pull request. "Building verification loops in Claude Code with skills" (July 22, 2026) names these standalone, embedded, chained and tied to PR, under the heading "Match the check to where it runs."